Programmers for a short-film festival use a C# tool on Claude Opus 5 that condenses submitted synopses. It has a "no deliberation" checkbox and a quality dropdown. The checkbox works until someone picks either of the top two quality settings, and then every request fails.

The dropdown maps to `OutputConfig.Effort`, and the checkbox sends `ThinkingConfigDisabled` in the `Thinking` property of the Anthropic C# SDK's `MessageCreateParams`. Claude Opus 5 accepts that disabled setting only at effort `high` or lower. Paired with `xhigh` or `max`, it returns a 400.

Two defaults matter here. Claude Opus 5 thinks by default, so turning thinking off has to be explicit. Its effort defaults to `high`, which is inside the range where disabling is accepted. The tool should grey out the checkbox at `xhigh` and `max`, or restrict the dropdown to `high` or lower while the box is ticked.